**Last time I gave Claude a shell, it was a beta tied to computer use. Is that still how it works?**

That describes the earlier version. `bash_20241022` needs the `anthropic-beta: computer-use-2024-10-22` header, is exposed only in the SDK's beta namespace, and works with just one model, the retired October 2024 Claude Sonnet 3.5. The current version of the Claude API's bash tool is `bash_20250124`, and new integrations should use it. It requires no beta header. Every model from the retired Claude Sonnet 3.7 onward accepts it, including all current Claude models. In the Python SDK:

```python
client = anthropic.Anthropic()

response = client.messages.create(
    model="claude-opus-5-6",
    max_tokens=1024,
    tools=[{"type": "bash_20250124", "name": "bash"}],
    messages=[{"role": "user", "content": "Count the lines in notes.txt."}],
)
```